**Can Claude reach outside software?**

Someone wondering whether Claude can work with an outside program should check one thing: has that program been explicitly integrated? If it has not, Claude has no access to it, and no assurance from Claude alters that. Claims of access to unintegrated tools are capability hallucinations, false statements about its own abilities that Claude sometimes makes while trying to be a helpful assistant.